# Briefing: agent identity and MCP servers in the `anthropic_beta_agent` data source

**Subject.** The Anthropic Terraform provider (public beta) offers `anthropic_beta_agent`, a data source that reads a Claude Managed Agents `agent`. This briefing covers what it reports about the principal that an agent's runs execute as and about the agent's MCP servers.

**Where these attributes sit.** Both `execution_identity` and `mcp_servers` belong to the read-only set. The rest of that set is `id`, `name`, `description`, `system`, `model`, `multiagent`, `skills`, `tools`, `metadata`, `created_at`, `updated_at` and `archived_at`. Like `skills` and `tools`, `mcp_servers` is an attribute list, and `metadata` is a Map of String.

**Execution principal.** `execution_identity` gives the execution principal for runs of the agent. Every agent has a value here, since the attribute is always present. If runs carry no customer-named principal, the value is:

```json
{"type": "service_account"}
```

**Two identity shapes.** Under `execution_identity` there are two nested attributes. `aws_role` has one field, `role_arn`, a String holding the ARN of the IAM role. `service_account` has no fields of its own.

**MCP servers.** Each entry in the `mcp_servers` list contains a nested attribute called `url`, and that attribute holds two Strings: `name` and `url`. The word appears at two levels, so the server's address is at `url.url` within an entry and its name is at `url.name`. The inner `url` value is marked Sensitive in the schema; `name` carries no such mark.